An organization on Claude Enterprise that wants to call Claude Tag endpoints from Python has had them in anthropic-sdk-python since 2026-10-23, the date of release 2.3.0. Seeing Claude Tag activity in analytics came later: on 2026-11-10 its metrics were added to both the summaries report and the users report. That release, 2.8.0, also gave Claude Tag's Slack channel settings a field named `reply_mode`.